Giving a new agent the Managed Agents agent toolset takes one object inside the `tools` array of the request body. The example call to the Claude API's Create Agent endpoint uses a single key for it, with no further settings beside it. Because `POST /v1/agents` is in beta, the header `anthropic-beta: managed-agents-2026-04-01` goes with the request. The value to put in `type` is `agent_toolset_20260401`.

```json
"tools": [{"type": "agent_toolset_20260401"}]
```